A founder under launch pressure learns that his new feature contradicts a promise in the company's published privacy policy. He asks the in-house lawyer whether they can ship anyway, carefully, and fix the wording later.

If the lawyer runs the feature through `/privacy-legal:use-case-triage`, the triage skill of the privacy-legal plugin in Anthropic's claude-for-legal GitHub repository, the answer it is built to give is firm. The skill tells Claude that a direct conflict with the privacy policy means a classification of STOP, and it specifically rules out "proceed with caution."

The reason is one of sequence: the conflict has to be resolved before the activity proceeds. The skill recognizes two kinds of resolution, a policy update or a redesign of the activity. STOP is one of four classifications, alongside PROCEED, PIA REQUIRED and DPIA MANDATORY.